OpenTelemetry (OTEL) export, configured in Organization settings, applies to the new unified Claude experience (Chat and Cowork unified) on Enterprise plans. If an organization has set it up, a conversation's cloud session, where Claude does agentic work such as running code, sends the same events as other cloud sessions. By default those events contain metadata only. Anthropic recommends using the Compliance API.